An agricultural cooperative wants Claude to reach four systems: a weather service with a token header, an old inventory tool with a username and password, files in Google Cloud, and a CRM that exchanges signed tokens.

The Claude Tag API (beta, Claude Enterprise organizations only) can add, update and delete four types of Bundle credential, one for each case:

- `bearer` adds HTTP headers to Claude's request.
- `basic` uses HTTP Basic authentication.
- `gcp_service_account_key` obtains an access token from Google.
- `oauth2_jwt_bearer` signs a JSON Web Token and trades it for an access token.

The type's name goes in `auth.type`, and its fields sit at the same level within `auth`. For the inventory tool, the developer sends:

```json
{
  "type": "basic",
  "username": "YOUR_USERNAME",
  "password": "YOUR_PASSWORD"
}
```

That object becomes the `auth` value in `POST /credentials`.